The Claude Console / API is one of the interfaces for accessing Anthropic's Claude. API stands for application programming interface. This entry is distinct from the other four interfaces, which are Chat (claude.ai), Claude for iOS, Claude for Android, and Claude Desktop. Using the Claude API and Console is also paid for separately from a paid Claude subscription (Pro, Max, Team, or Enterprise).